A pilot project at an environmental agency has ended, and Tomás wants its add-on package, including a command that fires whenever a session starts, off every staff machine. Some field offices have not updated Claude Desktop in a while.

In the Claude for Government admin portal, he opens the **Plugins** card under **Settings > Config**, clicks the plugin's remove icon, and saves the change. Claude for Government stops delivering the plugin. Claude Desktop removes it for members who have it the next time it syncs the organization's plugin list, which happens at startup and periodically while it runs.

The field offices may be an exception. Claude Desktop versions earlier than 1.46388.1 keep the plugin until the member removes it, and that includes its hooks, such as the session-start command. Tomás asks members on those versions to remove the plugin themselves.